A freelance developer, Kenji, has been hired to connect a client's web app to its billing provider. He has to write the connecting code, set up the notifications that the app receives about billing events, and check that his handlers work without waiting for those events to happen on their own.

The client uses Paddle, and the Paddle listing on the Claude marketplace names all three tasks. According to the listing, an agent connected to the Paddle MCP server can "generate integration code, configure webhooks, and simulate events for testing." Webhooks are the event notifications in Kenji's second task. The Paddle MCP server is remote and hosted, and the agent connects to it over HTTPS.

Kenji can follow the same order in his project: have the agent generate the integration code, then configure the webhooks, then simulate events to test what he has built.